Eric Liu, Product Manager at Notion, compared Notion's own agent with Claude in Anthropic's Claude Managed Agents case study: "Our agent is good at using Notion, but it's not the best at coding, and Claude is very good at that." He added that there is "a whole world of files beyond Notion pages" and that Claude is really good at generating "that long tail of artifacts." Liu also described kicking off 30 prototype tasks at once, leaving, and coming back to find them all completed.